**Schedule overrides and maintenance windows in PagerDuty, compared**

Two PagerDuty objects apply for a bounded period and are easy to confuse. The endpoint reference of the `pagerduty-api` skill in Anthropic's claude-tag-plugins repository shows that they act on different things: an override belongs to a schedule and names a user, while a maintenance window belongs to services and suppresses incident creation for them.

| | Schedule override | Maintenance window |
|---|---|---|
| Attached to | One schedule | One or more `services` |
| Time fields | `start`, `end` | `start_time`, `end_time` |
| Create | `POST /schedules/{id}/overrides` | `POST /maintenance_windows` |
| Remove | `DELETE /schedules/{id}/overrides/{oid}` | `DELETE /maintenance_windows/{id}` |

An override request looks like this:

```json
{"overrides":[{"start":"<start>","end":"<end>",
  "user":{"id":"<user id>","type":"user_reference"}}]}
```

A maintenance window request has its own wrapper and a description:

```json
{"maintenance_window":{"type":"maintenance_window","start_time":"<start>",
  "end_time":"<end>","description":"<text>",
  "services":[{"id":"<service id>","type":"service_reference"}]}}
```

Reading them back also differs. `GET /schedules/{id}/overrides` requires `since` and `until`, and optionally takes `editable` and `overflow`. A single maintenance window can be fetched or edited with `GET` or `PUT` on `/maintenance_windows/{id}`.

To confirm that an override took hold, fetch the schedule with `GET /schedules/{id}`. The response separates the raw rotation configuration in `schedule_layers[]` from `overrides_subschedule`, and its `final_schedule` field is the one that reflects what is actually in effect after overrides. Passing ISO-8601 `since` and `until` values scopes the rendered entries to the period being checked, and `time_zone` is accepted as well.

If a colleague is covering a shift, an override is the matching tool. If a service should not open incidents for a stretch of time, the maintenance window is.